"Contribution" is defined in section 1 of the Individual Contributor License Agreement v2.2 for the k12-teacher-skills project. It means any original work of authorship, including modifications or additions to an existing work, that the Contributor intentionally submits to Anthropic, PBC. The submission must be for inclusion in, or documentation of, any of the products that Anthropic owns or manages, which the agreement calls the "Work".